Bringing contacts into Resend from a CSV file, placing them in audience segments and managing the topics they subscribe to are all tasks an AI agent can perform. The same five operations (create, list, get, update and remove) apply both to contacts and to custom contact properties, meaning custom contact attributes. All of this is offered by the Resend connector in the Claude marketplace, whose import tools include `create-contact-import` and `get-contact-import`.